**Reusing existing data documentation to improve Claude's SQL**

Teams that manage data with dbt or similar tools can copy relevant descriptions into the prompt that asks Claude to turn a question into SQL. Useful material covers what each table holds (from dbt `.yml` files), how columns are calculated and which business rules apply, how tables relate and their data lineage, and which quality checks and expectations exist. For time-sensitive queries, how often the data updates matters too. The September 23, 2024 Claude Cookbook guide "Text to SQL with Claude" groups these additions under data catalog information.